**I've done plenty of differential expression work. What plots does the Claude Science viewer give me, and can I adjust thresholds?**

The gene expression viewer in Claude Science offers four views of the same results:

- **Heatmap** shows the top genes' levels in each sample. It needs your counts.
- **Volcano** shows how much each gene changes and how strong the evidence is.
- **Genes** lets you look up a gene's fold change and adjusted p-value.
- **Pathways** shows which sets of related genes change together.

Thresholds are adjustable in **Volcano**: drag the cutoffs to change which genes pass. To follow a single gene as you switch from view to view, search for it. The viewer is interactive on a computer, after you add Claude Science to Claude.